**Finding the tallies and the results address of a canceled batch**

When a Message Batch is canceled through the Claude API's beta endpoint, the example response breaks its requests down as 10 `canceled`, 30 `errored`, 10 `expired`, 100 `processing` and 50 `succeeded`. Those five numbers sit together in the object named `request_counts`. The same response contains an address made of `https://api.anthropic.com/v1/messages/batches/`, the batch ID (`msgbatch_013Zva2CMHLNnXjNJJKqJ2EF` in the example) and the suffix `/results`. That address is the value of the field `results_url`.